# Troubleshooting: Objections to an MCP Proposal and the Principles Behind Them

The design principles of the Model Context Protocol (MCP) guide how proposals are evaluated, how tradeoffs are weighed and how the protocol evolves. They apply to Specification Enhancement Proposals (SEPs) and to extensions. They are separate from the specification's architectural design principles, which describe how servers and clients are built, so check which set a reviewer means.

**Objection: "MCP already has a way to do this."**
The principle is "convergence over choice." MCP wants one way to solve a problem and selects a single well-designed path, even when that forces a harder decision early, because multiple approaches fragment the ecosystem. Convergence is tested in extensions and committed in the specification.

**Objection: "This works only if everyone is equally capable."**
The principle is "interoperability over optimization." Clients, servers and models differ widely in sophistication, so MCP prefers features that degrade gracefully. Rework the feature so that it does not depend on every participant matching the most capable one.

**Objection: "This exists mainly because today's models struggle."**
The principle is "capability over compensation." For such a proposal, MCP asks whether models will outgrow the need sooner than the protocol can get rid of the added weight. Address that question in the proposal.

**Objection: "Nothing is running yet."**
The principle is "demonstration over deliberation." A working prototype is required before a SEP can be accepted. MCP gives more weight to working implementations and real usage evidence than to theory or hypotheticals, and it encourages prototyping over design by committee.